**I switched our Claude API telemetry destination from `exclude` to `include` and didn't resend the workspace IDs. Which workspaces does it cover now?**

None, until you add one. When an update to an OpenTelemetry telemetry destination changes the `workspaces` type and leaves out `workspace_ids`, the old list doesn't carry over: the new list starts empty. What an empty list means depends on the type. With `include`, the destination covers only listed workspaces, so it covers no workspace until one is added. With `exclude`, it covers everything except listed workspaces, so a change to `exclude` without IDs makes it cover every workspace.

To change the type and set the list together, send both in the update:

```json
{
  "workspaces": {
    "type": "include",
    "workspace_ids": ["wrkspc_..."]
  }
}
```